The `error` object is the top-level part of a Claude API error response that describes the failure. Errors are always JSON, and this object always has a `type` and a `message`. Next to it sits `request_id`, which helps with tracking and debugging.

```json
{
  "type": "error",
  "error": {
    "type": "not_found_error",
    "message": "The requested resource could not be found."
  },
  "request_id": "req_011CSHoEeqs5C35K2UUqR7Fy"
}
```

The API versioning policy allows values in these objects to expand and new `type` values to appear.